**`ant` CLI or SDK worker if I need custom memory behavior?**

*Choosing how to run self-hosted Managed Agents. I want deletions off and faster syncing. Will either worker do?*

Only the SDK worker will. Both can mount memory stores for self-hosted Claude Managed Agents (beta): `ant` CLI 1.33.0 or later, or `EnvironmentWorker` from the Python, TypeScript, or Go SDK. The `ant` CLI worker, however, always uses the defaults, a 15-second sync interval with deletions `"enabled"`.

The two settings you want are `EnvironmentWorker` options, named `memory_sync_interval` and `memory_sync_deletions` in Python. Set them at every place you construct the worker, which includes a webhook handler if that is where yours is created.